A new piece of AI guidance lands in an in-house lawyer's inbox on Monday morning. It runs for pages, and before she can say anything useful to her team she needs a clean inventory of what it actually demands.

That inventory is Step 2 of the reg-gap-analysis skill, part of the AI Governance plugin in Anthropic's claude-for-legal repository. The skill compares a new AI regulation against a company's current governance posture. At this step it directs Claude to read the regulation, guidance or summary and list every substantive requirement in a four-column table:

```markdown
| # | Requirement | Citation | Category |
|---|---|---|---|
| 1 | [requirement] | [section] | [see categories below] |
```

Each row carries a number, the requirement itself, the section it comes from, and a category such as transparency or human oversight. The numbered requirements are then compared one by one against current practice in Step 3.